**`fallback_has_prefill_claim: false` in a beta Messages API refusal**

When `stop_details.fallback_has_prefill_claim` is `false` in Claude's beta Messages API, resend the original request body unchanged with the `fallback_credit_token` attached. The appended-`assistant` retry is unavailable because there is no continuable partial content, or because the request uses `output_format` or a `tool_choice` that forces tool use. One exception applies: if such an `output_format` or forced-`tool_choice` request was refused after server tools (including MCP connector tools) had executed, neither retry form may redeem the token. On a 400 saying it must be redeemed by continuing the partial response, discard the token and retry without it.